# Promoting the newest plugin build when `latest` is not accepted

A pinned plugin in a Claude Enterprise organization stores new uploads without serving them. To give members the newest build through the Plugins API, you name its version ID. Sending `{"served_version_id": "latest"}` to `POST /v1/organizations/plugins/{plugin_id}` returns `400`.

**1. Find the ID.** The versions list (scope `read:plugins`) is ordered newest first. In Python:

```python
client = anthropic.Anthropic()

versions = client.organization.plugins.versions.list(
    "plugin_01Hq3vX8kZcN2mB7pR4tY9wL", limit=50
)

for version in versions:
    print(f"{version.id}: {version.manifest_version}")
```

**2. Send that ID and nothing else** (scope `write:plugins`):

```python
plugin = client.organization.plugins.update(
    "plugin_01Hq3vX8kZcN2mB7pR4tY9wL",
    served_version_id="pluginver_01Jd5sK2nQ8wE4rT6yU1iO3p",
)
print(f"served_version_id: {plugin.served_version_id}")
```

The body must have exactly one field. An omitted or `null` value, an extra field, or a value without the `pluginver_` prefix, such as the manifest version `1.5.0`, produces `400`. A properly prefixed ID copied from a different plugin produces `404`.

**3. Read the result.** The full plugin comes back, for example with `served_version_id` and `latest_version_id` both equal to the promoted ID, `served_version_pinned` set to `true`, `manifest_version` at `"1.5.0"`, and the `content_scan` and `components` of the served version. No upload took place, so the list from step 1 has not grown. Members already have the build when the call returns.

**If the build misbehaves,** repeat step 2 with an earlier ID from the list, because a rollback is the same call.

Two limits apply in either direction. The plugin must be organization-owned, since a member's plugin returns `403`. Every success also leaves the plugin pinned, and the pin cannot be lifted through the API or in claude.ai.